# Briefing: The AWS Work Behind the Claude Customer Support Agent

The Claude Customer Support Agent, a quickstart in Anthropic's anthropics/claude-quickstarts repository, retrieves knowledge from Amazon Bedrock. Whoever handles the AWS account has two jobs.

**Job one is credentials.** The README's procedure starts in the dashboard for IAM, AWS's Identity and Access Management service. A new user is created there with "Attach policies directly" chosen and `AmazonBedrockFullAccess` as the attached policy. An access key is then created for that user, with "Application running on an AWS compute service" selected. AWS displays the Access Key ID and Secret Access Key a single time, during creation. The README therefore says to save them securely, paste them into the app's `.env.local` file and never share them publicly.

**Job two is the knowledge base.** Creation starts in Amazon Bedrock with "Knowledge base" and "Create knowledge base", and it involves these choices:

- The knowledge base needs a name, and "Create a new service role" can be left in place.
- It needs a data source. The README's example uses Amazon S3, which calls for a bucket created beforehand to hold the uploads. Files may instead be uploaded once the knowledge base has been created.
- It needs a location, which can be S3 buckets, folders or even single documents.
- It needs an embedding model, and the example picks Titan Text Embeddings 2.
- For storage of the vectors, the README selects "Quick create a new vector store".

After confirmation, the knowledge base ID can be read from the knowledge base overview.